## Questions from an authorization server operator about SEP-2468

**What is this proposal for?**
SEP-2468 is a Model Context Protocol (MCP) proposal, created 2026-03-25 and now Final, that mitigates OAuth mix-up attacks. In such an attack a client is led to associate an authorization response with the wrong authorization server. The defense is the `iss` parameter, which states the issuer of the response so that the client can check it.

**Our server does not set `authorization_response_iss_parameter_supported`. Will MCP clients start rejecting our flows for lacking `iss`?**
No. Under SEP-2468, authorization servers that do not advertise support are unaffected by that change. The rejection of flows without `iss` applies where the server's metadata sets the flag to `true`.

**Should we send `iss` anyway?**
The proposal says MCP authorization servers SHOULD include it, in error responses as well, and that servers doing so MUST advertise it with `authorization_response_iss_parameter_supported: true`. Future SEPs and releases may change the SHOULD to a MUST, so consult the current MCP specification, which is authoritative over the SEP text.

**Where is the security analysis of the mechanism?**
RFC 9207 Section 4 documents the security considerations for `iss`. SEP-2468 reuses that established mechanism instead of introducing MCP-specific issuer binding fields.

**Is there client code that shows how our responses will be handled?**
Yes, in two languages. The MCP TypeScript SDK's reference implementation is pull request #1957 in modelcontextprotocol/typescript-sdk, and the MCP Go SDK's is pull request #859 in modelcontextprotocol/go-sdk.